**Setting up a Ruby service that both calls and streams Claude**

Suppose a Ruby service using the Anthropic Ruby SDK makes quick one-shot calls and also streams long replies. Two settings govern waiting. The `timeout` option, in seconds, replaces the 10-minute default for non-streaming requests. The `stream_idle_timeout` option, also in seconds, replaces the default rule that a started stream fails after 5 minutes without data, and `nil` removes that idle limit. Either option can go on the client or in a call's `request_options`.

The two interact: a `timeout` set in either place also cuts off a stream that lasts longer than its value. The service therefore puts only the idle limit on the client and applies the short timeout per call.

```ruby
anthropic = Anthropic::Client.new(stream_idle_timeout: 60)

anthropic.messages.create(
  max_tokens: 1024,
  messages: [{role: "user", content: "Hello, Claude"}],
  model: :"claude-opus-5-6",
  service_tier: :auto,
  request_options: {timeout: 5}
)
```

That call writes `model` and `service_tier` as literal symbols. Both are enum parameters, which accept a fixed set of named values, and the SDK gives them a "relaxed" type that takes a literal or a constant. Constants such as `Anthropic::MessageCreateParams::ServiceTier::AUTO` and `Anthropic::Model::CLAUDE_OPUS_5_6` keep the tagged type information that the Sorbet type checker reads.

When the service assembles a request in one method and sends it from another, a params object carries it, and Ruby's double splat expands the object into the call:

```ruby
params = Anthropic::MessageCreateParams.new(
  max_tokens: 1024,
  messages: [Anthropic::MessageParam.new(role: "user", content: "Hello, Claude")],
  model: Anthropic::Model::CLAUDE_OPUS_5_6
)
anthropic.messages.create(**params)
```

No `timeout` applies to this second call from either place, so it runs under the 10-minute default.